Only what a browser would allow: that is the limit on a desktop app made from a Claude artifact when it runs at the permission level called Default. Two further levels exist, App permissions and Full computer access, making three in total. Together they form the permission system for apps installed on Mac or Windows with Claude's "Install as app" feature.